`subagents` is the member of the `multiagent_20261001` block that holds the roster in Claude Managed Agents (beta). The roster is the set of existing agents to which the coordinating agent can delegate tasks. It has this shape, with entries in place of the dots:

```text
subagents: {"type": "enabled", "predefined_agents": [...]}
```

Supplying `predefined_agents` is optional, except that disabling `subagents.inline_agents` requires at least one entry. The list accepts up to 20 agents.